After approving access on an outside service's sign-in page and returning to Claude, a user may wonder whether the link was established. There are two signs to check together: the connector is listed, and it doesn't show a **Connect** button. The place to look is the "your connectors" list in Claude, found at https://claude.ai/customize/connectors/yours.